Text that Claude sends through SendUserMessage or Cowork's message tool may appear in Claude Code's OpenTelemetry `tool_input` as nothing more than a length. That became the behavior without response logging in version 2.1.332, dated November 25, 2026. The release also introduced an `assistant_response` event for this text, which depends on response logging. The switch that lifts the length-only limit and enables the event is `OTEL_LOG_ASSISTANT_RESPONSES=1`.